**Q: I don't have a PDF, only some contract text I copied. Do I need to convert it to a PDF before following the Claude Cookbook summarization guide?**

There's no need to convert anything. In "Summarization with Claude" (Claude Cookbook, August 7, 2024), data preparation has three parts: extracting text from the PDF, cleaning that text, and making sure it's ready for input to the model. Those steps turn a PDF into a Python string named `text`. Since you already have the words, the guide lets you skip the step and define `text = <text blob>` directly:

```python
text = """Paste your contract text here."""
```

From there, continue to basic summarization with Claude. Should you later work from a PDF, return to the extraction and cleaning functions, which use the `pypdf` package.